**Is there a full list of cases where Claude won't hand back a resumption token? I'd like to predict it up front.**

There's no exhaustive list, so check each response. In the Resumable Messages beta of the Claude API (header `resumption-2026-10-08`), the resumption token is what lets a follow-up request continue a stopped turn. Two cases are certain:

- A compaction request never gets a token.
- A response gets none when its resuming request wouldn't fit in the request size limit or the context window.

A short response might not get one either, and other conditions can also prevent it. At `max_tokens`, `server_timeout` or `pause_turn`, a tokenless stop shows a `resumption` field of type `unavailable` in `stop_details`.